**Decision guide: what to use in place of a prefill on the Claude API**

Models newer than Claude 4.5 return a 400 error when a Messages API request ends with a prefill, meaning an `assistant` message in the last position of `messages` that Claude is meant to continue. The first change is the same for every use case: make the last entry in `messages` a `user` message. After that, the choice depends on what the prefill was doing.

**Do you need JSON that matches a schema?** Use structured outputs. This feature makes Claude's response follow the schema that you supply.

**Does a value have to be one of a few fixed options?** Put an `enum` in the structured outputs schema. It restricts the value to the listed options, with one exception: on Claude 5.5 and earlier models, capitalization isn't covered by that restriction.

**Do you need some other format?** Describe it in the system prompt, which is the `system` field of the request. A numbered list or a single line of plain text would be handled this way.

**Was the prefill there to skip introductory text?** Ask for a direct answer in the system prompt.

The last two routes give a weaker assurance than the technique they replace. A prefill sets how the response starts, because Claude continues text that you wrote. An instruction in `system` doesn't guarantee the opening, so your code should check the text that comes back before it uses that text.